**Q: My call to create a federation rule came back with a 403. Is there a specific error code I should be checking for?**

Yes. The Claude API's Create Federation Rule endpoint, `POST /v1/organizations/federation_rules`, has one error code of its own, `sandbox_egress_restricted`, and it comes with HTTP status 403. A federation rule is the authorization rule that binds an external OIDC identity to Anthropic.

To see whether this code is what you got, read `error.details.error_code` in the response body and compare it with `sandbox_egress_restricted`. The status number alone doesn't settle it, because this endpoint can also return the Claude API's general HTTP errors, as any method can.